Usage credits, which let Claude members continue past a seat's included usage limit, do not apply to current usage-based Enterprise plans. They belong to Team plans and seat-based Enterprise plans. A usage-based Enterprise plan has no included allowance in the first place, so there is nothing to run out of: every bit of usage is billed at API rates, starting with the first token.